An intern at a coffee-subscription service is building a small status widget that counts the open cases Anthropic has sent for review. The team lead is about to paste a key into chat, reasoning that it was created only for this purpose and can do little else.

That reasoning is wrong for the beta Safety Cases API on Claude Platform. The credential is a Console Admin API key, created while the API is available to the organization. It automatically gets `read:compliance_review_cases` and `write:compliance_review_cases`, and these come on top of everything else that a Console Admin API key does, such as managing workspaces. There are no scopes to select when the key is created, so the reason for creating it doesn't narrow it to Safety Cases.

The lead should treat it as a full admin credential: limit who holds it, and delete it once it is no longer needed.